**Q: I thought tokens only mattered for billing. Do they have anything to do with when I hit a Claude rate limit?**

They matter for both. Claude usage is measured in tokens, and tokens are the unit of measurement whether you are monitoring a usage bill or wondering when a rate limit will kick in. Knowing how many tokens a piece of text uses therefore helps with both concerns. Claude Academy's "Tokens: why some inputs cost more than others," in the "How AI works" collection, teaches what a token is, how to predict how many tokens a piece of text will use, and how tokens encode meaning.